**Q: Where does related-skills-surfacer get its context?**

Before matching recent tasks against the registry of community skills, the related-skills-surfacer skill in the claude-for-legal legal-builder-hub plugin tells Claude to load two sources. The first is the plugin's configuration file:

```
~/.claude/plugins/config/claude-for-legal/legal-builder-hub/CLAUDE.md
```

From that file Claude takes the practice profile and the list of installed skills, so that it doesn't suggest something the user already has. The second is the registry cache from the registry-browser skill. With both loaded, the workflow checks what other plugins have been doing and matches that activity against the registry.